**What is Tanium Cloud? I came across it in the Claude Marketplace.**

Tanium Cloud is an endpoint security and management product from Tanium. Its Claude Marketplace listing files it under "Endpoint Security and Management" and labels it "Powered by Claude". The tagline on the listing reads "Real-time visibility and control across every endpoint". Endpoints here are the devices that an organization's IT and security staff manage and protect. Tanium's description addresses IT and security operators, and it covers seeing those devices in real time, controlling them, and finding and fixing problems such as vulnerabilities and missing patches.